# Choosing a minimum Anthropic PHP SDK version for September 2026 features

Find each feature the application needs, then require the highest version among them.

| Need | First version | Release date |
|---|---|---|
| `claude-fable-5-1` or `claude-mythos-5-1` | 0.46.0 | 2026-09-01 |
| `claude-opus-5-5` | 0.51.0 | 2026-09-22 |
| Inline tool definitions and MCP tool-list pinning (beta) | 0.51.0 | 2026-09-22 |
| `compactBeforeNextTurn()` on the tool runner | 0.51.0 | 2026-09-22 |
| Static `with()` constructors on discriminated unions | 0.51.0 | 2026-09-22 |
| `claude-sonnet-5-5` | 0.52.0 | 2026-09-28 |
| The `between_tools` thinking type | 0.52.0 | 2026-09-28 |
| Generally available cache diagnostics | 0.52.0 | 2026-09-28 |
| `region` in the Vertex client | 0.52.0 | 2026-09-28 |
| The endpoint that lists spend limits | 0.54.0 | 2026-09-30 |

MCP stands for Model Context Protocol. A discriminated union is a type whose variants are told apart by a tag field.

An application that calls `claude-opus-5-5` and uses the tool runner's `compactBeforeNextTurn()` needs only 0.51.0, since both arrived in that release. Adding `claude-sonnet-5-5` raises the floor to 0.52.0. That version also made cache diagnostics generally available through `diagnostics`, which appears on both `MessageCreateParams` and `Message`.

Applications on the Vertex client have a deprecation to consider. Version 0.52.0 began accepting `region` and deprecated `location`, so code that requires 0.52.0 or later should pass `region`.

An administrative script that lists spend limits has the highest requirement here, 0.54.0. Version 0.53.0 shares the date 2026-09-30 but did not yet include the list endpoint.